Three chores come with giving Claude tools through the Claude API: handling the tool calls, handling the tool results, and managing the conversation as it grows. A developer who would rather not code these steps manually can hand them to the SDK, which then drives the agentic tool-use loop, wraps errors, and supplies type safety. The feature in Anthropic's client SDKs that does this is the tool runner, and its status is beta.